Once all parts of a draft protocol have been generated, five actions remain for a user of Anthropic's clinical-trial-protocol skill. The sections are concatenated in Step 5, the complete protocol is reviewed, and a biostatistician validates the sample size calculation. The protocol is then submitted to FDA for a Pre-Submission meeting, if applicable, and to the Institutional Review Board (IRB) for approval. These are the next steps given in the skill's example Step 4 summary, in the anthropics/life-sciences repository.